Claude can end up being offered browser operations that a driver has no way to perform. Take a driver for the beta browser toolset (Anthropic Python or TypeScript SDK) that serves three members, then subclass it to add tracing: every default-on member is now offered. The cause is the `execute` override, which makes the SDK treat all members as implemented. Disable the extras through `configs` prior to running it.